**Looking for confidence intervals, not just means, on the released Claude models in DeepResearch Bench II.**

**Answer:** Anthropic's November 3, 2026 measurement gives task-by-task differences with 95% intervals. On the 44 tasks that every setting answered and the judge fully graded:

- Claude Opus 5.5 (`medium`) over Claude Sonnet 5.5 (`high`): 2.4 points (1.0 to 3.8)
- Claude Fable 5.1 (`high`) over Opus 5.5: 2.8 (1.4 to 4.3)
- Fable 5.1 (`high`) over Sonnet 5.5: 5.2 (4.0 to 6.5)

On all 50 tasks, with refused or stopped attempts scored 0, the leads over Sonnet 5.5 disappear. Opus 5.5 is at -2.2 (-7.6 to 3.2) and Fable 5.1 at `high` is at 0.2 (-5.5 to 5.9). Both intervals span zero.